Going from a ticket to an open pull request in 90 minutes is the hands-on task that attendees work through with Claude Code. The steps are cloning the repository, tracing the code, building the feature and opening the pull request, while Anthropic and Tenex engineers stay on the call to help anyone who is blocked. This exercise begins in the first minute of the Virtual Claude Code Workshop.